A climate researcher, Lukas, started a very long simulation through a claude.ai connector and came back more than a week later to hear from Claude that it had hit a tracking limit. He assumed the simulation had been killed and nearly restarted it. That assumption may be wrong. The simulation is an MCP task, a long Model Context Protocol tool call that runs on the connector's server, and in cloud sessions and claude.ai chats such tasks have a seven-day tracking limit. Reaching it doesn't mean the job stopped: it can still be running on the server.

His next step depends on where the task began. In a Claude Code cloud session, he asks Claude to check the task again. In a claude.ai chat, he asks Claude to find the outcome with the server's other tools.